"What will we see, and in what order, when the signer changes?" A site reliability engineer at a ski resort's lift-ticket vendor is filling in that section of an on-call runbook for the job that checks Anthropic's signed access log.

The Access Transparency transparency log (beta, served through the Compliance API) changes keys in two ways, so the runbook needs two entries. A rotation is a cutover: from some checkpoint on, the new key signs new checkpoints (the log's signed statements) in place of the key it replaces. When the rotation is planned, the new key shows up in the `log_keys` array of `GET /v1/compliance/transparency_log/keys` before it has signed anything. An addition puts a key beside the current one, and here the order is reversed: `log_keys` lists the added key after it starts signing. Its earlier absence from the array is expected.